A trainer at an architecture practice is writing an onboarding guide for new staff who will use Claude. The practice has set up its own encryption keys, and he wants to avoid describing a feature that staff will find switched off or working differently.

His caution is warranted. With customer-managed encryption keys (CMEK), meaning an organization's own encryption keys, some features are off and some are changed. The page titled "What CMEK covers on Claude Enterprise" lists which ones. The Claude changelog entry announcing that Unified Claude now works with CMEK, for eligible organizations that have set it up, points readers to that page for the list.

The trainer opens "What CMEK covers on Claude Enterprise" and compares its list with his draft. He removes any feature listed as off and rewrites the description of any feature listed as changed.